**Why does fallback fail with the tool runner when I never turned on threads?**

*I'm new to the Claude SDK. My standalone requests fall back fine after a refusal, but retries break once I use the tool runner. I don't recall enabling anything special.*

You didn't have to: the SDK's tool runner uses message threads by default. Client-side fallback, the beta middleware that resends a refused Messages API request to the next model on your list, has a known limit here. Its retry fails when the refused request is one that continues a message thread.

So the failure comes from the thread, and the tool runner is simply the route by which your app picked threads up. The same limit applies to any request of your own that continues a thread on a client with the middleware.